**Q: New to this. When I list a thread's events for Claude Managed Agents on Amazon Bedrock, do I ask for `page=2` to get the next batch? And can I step back a page?**

The `page` parameter isn't a page number. On the beta List Session Thread Events endpoint, `page` is an optional query string that accepts a cursor, meaning the value an earlier response gave you in its `next_page` field. The cursor is opaque, so copy it unchanged and don't try to build or decode one. Leave `page` off the first request, then continue like this:

```
GET /anthropic/v1/sessions/{session_id}/threads/{thread_id}/events?page={next_page}
```

As for going back, pagination on this endpoint moves forward only, so the cursor takes you to the following page and offers no way to reverse.